The Pull Request Review Crew in Claude Quickstarts (GitHub repository anthropics/claude-quickstarts) is a crew of agents on the Claude Agent SDK that reviews each pull request. It splits code review into steps (find, prove, fix and review), each with its own agent and prompt. Plain code decides what stands: every finding needs a failing test that the crew's code runs, and every fix must pass that test.